**Festival and reference tools in Viberate music data**

Viberate music data, a music industry plugin in the Claude marketplace, lists three festival tools that share the prefix `get_festival_`:

```
get_festival_chart
get_festival_details
get_festival_lineup
```

Alongside them the plugin has one more tool that is named for neither artists, tracks, festivals nor subscriptions:

```
get_reference_data
```

The marketplace page gives these tools by name only and does not describe their inputs or outputs.